**`mcp_server_url` limits on a `wag` credential**

`mcp_server_url` holds the MCP server's `https` URL, as declared on the agent, on a `wag` credential (workload authorization grant, beta in Claude Managed Agents). It allows at most 2,047 characters. The URL must use the default port and a public ASCII hostname with no trailing dot, and it can't contain a username or password. It also can't point to an MCP tunnel. `https://mcp.example.com/mcp` has the accepted form.